A data analyst at an equipment rental company is designing a database table to log which part of a PDF catalog backs each answer her assistant gives. Before she writes the schema, she needs to know what pieces of information she will receive.

Citations in the Claude API supply them. When citations are enabled on a PDF document block with `"citations": {"enabled": True}` (Python), each citation contains these fields:

- `cited_text`: the exact text from the document supporting Claude's statement
- `document_index`: which provided document is referenced
- `document_title`: the title assigned to that document
- `start_page_number`: where the cited text begins
- `end_page_number`: where the cited text ends

Her table can have one column per field. The page-number fields belong to PDFs; if she later sends plain text sources, the citations give character positions instead.